**Q: How many bundle IDs fit in one App Attest registration for the Claude API, and who's allowed to create it?**

Between one and 32. The person setting it up needs the admin role in your Claude Console organization, along with your Apple Developer Team ID.

The registration is called an app integration, and it's what lets your iOS or macOS app authenticate to the Claude API with App Attest. Go to `platform.claude.com/keys/app-integrations` in the Claude Console and click **Create app integration**. The form asks for a name, the workspace to bill, the Team ID and the bundle IDs. Choose the workspace carefully, since it can't be changed later. Click **Create app integration** again to finish.